Open dispute deadlines are meant to land in the "do these three things" list that the review-reputation skill in Anthropic's Small Business plugin produces. On a Stripe dispute, the deadline is read from `evidence_details.due_by`. For a shop that uses Square, Claude calls the disputes endpoint via `make_api_request` for the date window, and those disputes receive the treatment that Stripe disputes get.